Safety Case review under Enterprise Frontier Safeguards (EFS) on Amazon Bedrock belongs to whichever party holds the storage bucket, the platform or its end customer. A Case begins when automated review finds possible misuse and a file listing the flagged transcripts appears under `review-cases/`. The holder should read those transcripts, investigate, and save an answer as `review-responses/CASE_ID.json`, replacing `CASE_ID` with the Case's ID. The answer is due within 7 calendar days of the Case's arrival.